**`record_time` in payroll-prep**

`record_time` is the Gusto tool through which the payroll-prep skill, from Anthropic's small-business plugin, changes a time punch, and the skill has no other way of doing so. It writes only the times the owner stated, after showing them to the owner, as an `update` of the existing shift rather than a second entry. An assumed time is never written. One re-read trap is noted: a contractor's confirmed hours come back with blank clock times, and they should not be written again.